Picking up a colleague's engagement midway, a junior lawyer wants to see what happened and when, starting with the latest event. With the ai-governance-legal plugin from Anthropic's claude-for-legal repository, the place to look is the matter's `history.md`. The matter-workspace skill defines it as an append-only event log with the most recent entry at the top, so the newest events are read first.

When a matter is created, the log is seeded with a single dated entry:

```markdown
## [YYYY-MM-DD] — Matter opened

Intake completed. Slug: `[slug]`. Status: active.
```

That entry notes that intake was completed, the slug (the matter's short identifier) and the active status. It also holds any initial context worth preserving beyond matter.md; the template's example is "Opened in response to inbound MSA draft from [counterparty]."